**Q: I'm writing a parser for Claude Code revocation events from the Compliance API. When a revocation was aimed at a whole runner or pool instead of a single token, how do I tell what it was aimed at?**

Check the optional subject fields on the `claude_code_credential_revoked` activity returned by `GET /v1/compliance/activities`:

| Field | Example | What the revocation targeted |
|---|---|---|
| `runner_id` | "ccrunner_01HX..." | every credential delegated from the runner |
| `runner_pool_id` | "ccpool_01HX..." | every credential delegated from the pool |
| `session_id` | "cse_01HX..." | every credential delegated from the session |
| `agent_id` | "cagt_01HX..." | every session created by the agent identity |

Each is an optional string that may be null, so your parser should handle both absent and null values.